The `agents/` directory of Tribe AI's Brand Voice plugin for Claude Cowork contains five agents, the components that handle the plugin's heavy autonomous work. Each one is defined in its own Markdown file, and the plugin's README labels them as follows:

```
├── agents/
│   ├── discover-brand.md          # Autonomous platform search agent
│   ├── content-generation.md      # Brand-aligned content creation
│   ├── conversation-analysis.md   # Sales call transcript analysis
│   ├── document-analysis.md       # Brand document parsing
│   └── quality-assurance.md       # Compliance and open questions audit
```